`eager_input_streaming: true` is the per-tool setting that replaces the `fine-grained-tool-streaming-2025-05-14` beta header when a Claude Sonnet 5.6 request includes the computer use toolset, `computer_toolset_20260801`. Sending that header alongside the toolset triggers a 400 error, so it has to go. Add the setting only to the user-defined tools (the ones your application defines) that need fine-grained streaming. In Python, one tool definition can be updated like this:

```python
tool = {**tool, "eager_input_streaming": True}
```